Owners who rely on a tool outside the named connectors can still bring it into their daily call planning, because Anthropic's Small Business plugin describes those connectors as "the tested paths, not a wall." The connector directory is searched first; failing that, the link is made through Zapier, and a raw API is never hand-built against. A newly connected tool is treated as an optional connector with the usual approval gates. The `call-list` skill offers this route through `build-connector`.